**Getting editor autocompletion while editing Claude Code shortcuts**

To get autocompletion in an editor while writing Claude Code keyboard shortcuts, point the keybindings file at the JSON Schema URL `https://www.schemastore.org/claude-code-keybindings.json`. The field that takes this URL is `$schema`, and it can be omitted. A second optional field, `$docs`, holds a link to documentation. The shortcuts themselves are grouped by context, meaning where they apply: every group pairs a `context` value with a keystroke-to-action map, and the groups form the top-level `bindings` array.

```json
{
  "$schema": "https://www.schemastore.org/claude-code-keybindings.json",
  "bindings": [
    { "context": "Chat", "bindings": { "ctrl+s": null } }
  ]
}
```